Crossword clue sets for a puzzle app usually arrive as clean JSON from Claude Sonnet 5.6, so the Python code parses every reply straight away. Now and then the parser crashes, or a field is missing.

The schema in `output_config.format` (structured outputs on the Claude API) guarantees valid JSON when a response finishes normally. The `stop_reason` field tells how it finished, so read it before parsing. Three values are warnings. `"refusal"` means Claude declined for safety reasons, and the output may not match the schema. `"max_tokens"` means the output may be incomplete. `"schema_enforcement_failed"`, returned on Claude Opus 5.6 and Claude Sonnet 5.6, means the output never matched the schema.

```python
if response.stop_reason == "refusal":
    ...  # may not match the schema
elif response.stop_reason == "max_tokens":
    ...  # increase max_tokens
elif response.stop_reason == "schema_enforcement_failed":
    ...  # discard the response
```